"How long do our chats with Claude stick around, and do we get a say?" asked the head of operations at a furniture wholesaler. Marek, who administers the company's Claude Enterprise organization, had been planning to remind staff to tidy up old conversations by hand.

Custom Data Retention Controls make the reminders unnecessary. In Claude Enterprise, conversations are retained according to the organization's own policy, and administrators configure the retention window, meaning the length of time that data is kept. The window can run from 30 days at the short end to indefinite at the long end. Marek can choose 30 days, a longer period, or no end date, but 30 days is the shortest setting in the range. Anthropic advises reviewing data retention policies again as usage grows across the organization.